Study Participation Data, meaning the responses, metadata and associated account data that Anthropic collects from participants in its research studies, surveys, or interviews, may be used to conduct research and for product and model improvement. Among the processing purposes in the Supplemental Anthropic Interviewer Privacy Policy is improving the Services and conducting research, including model training.